Someone who keeps their books in Xero may want to see profit and loss, how much cash is on hand, which invoices are still outstanding, or who the top customers are, directly from Claude. The Claude marketplace offers a plugin for this purpose, named Xero. Its listing says that it gives access to Xero financials from any Claude conversation, and it carries an "Add to Claude" link.